**Q: I want a morning digest widget from Claude on Android that also emails me. If I get bored, I'll just uninstall and it stops, yes?**

No. For content like a morning digest, Claude sets up a scheduled task in the chat, and each run counts toward your usage limits. The task keeps running if you remove the widget from the home screen, sign out, or uninstall the app. Delete it under Scheduled; deleting the widget in the app usually does that too.

As for email, Claude is told not to send email or messages from a widget's task. It can save a Gmail draft or show the text on the widget. Custom widgets are in beta on Pro, Max, and Ultra.